Provisional mode is a setting of the `/ip-legal:clearance` skill in the ip-legal plugin of Anthropic's claude-for-legal GitHub repository, a skill that performs a first-pass trademark triage and not a clearance opinion. When the user says "provisional," Claude runs the clearance normally against four generic defaults: middle risk appetite, lawyer role, US jurisdiction (USPTO plus common-law), and no playbook. Having no playbook means Claude does the full analysis rather than matching the mark against a list of positions.